Every time the agent behind a brewery's batch-planning tool needs a go-ahead, the Java worker logs "done" and closes its connection. The culprit is one line in the event loop: `if (event.isSessionStatusIdle()) break;`.

In Claude Managed Agents, a session-idle event carries a stop reason, and idle does not always mean finished. The stop reason `requires_action` says that the session is waiting on the client, as it does when a tool call has paused for a decision. A loop that exits at that point walks away from a session that still needs an answer. The fix is to guard the `break` so that it fires only for other stop reasons:

```java
try (var stream = client.beta().sessions().events().streamStreaming(session.id())) {
    for (var event : stream) { // direct iteration needs Java SDK 3.3.0+
        if (event.isSessionStatusIdle()) {
            // requires_action: waiting on you, keep streaming
            if (!event.asSessionStatusIdle().stopReason().isRequiresAction()) break;
        }
    }
}
```